Voicemail transcripts flow all day through a property-management tool that asks Claude to summarize each one. The instruction is two lines long, and everything else in the request is a transcript that no other request contains. The owner sees a large `uncached_input_tokens` total in his Claude API usage data and assumes that most of it can be repriced cheaply.

Prompt caching discounts only input that is shared and byte-stable across requests. Unique per-request payload, such as these transcripts, can never be cached. The measured `uncached_input_tokens` figure therefore has to be blended with a profile of how the code builds each request, separating the repeated part from the one-off part. Here only the two-line instruction repeats, so the caching savings ceiling is small. The ceiling is also small on a workload that is already well cached, and an honest estimate reports it that way.